**Is the "Gemini" entry in the Claude plugin marketplace for a crypto exchange? I saw it while browsing and wasn't sure what it does.**

Yes. The plugin listed as "Gemini" in the Claude plugin marketplace on claude.com is Gemini MCP, and it brings the Gemini digital-asset exchange directly into Claude. Its listing describes it as a secure read-only plugin that connects AI assistants to three things: live crypto markets, prediction markets and the user's own trading accounts. Because the plugin is read-only, Claude can look at market and account information through it but does not move funds. The listing includes an "Add to Claude" link.